**Removing something from Cognee memory**

A Claude Code user with the Cognee Memory plugin might say "delete that from memory" or ask it to forget an earlier conversation about tennis. Requests of this kind, where the user wants stored data forgotten, deleted or removed from memory, are the intended trigger for the plugin's `cognee-forget` component, which takes that data out of Cognee memory.